Retrying a Zoom request that hit a per-second limit can be done by waiting `Math.pow(2, attempt) * 1000` milliseconds and adding a random extra, called jitter, of up to 20% of that wait. With a default of five attempts, the loop ends in an error if none gets through:

```javascript
throw new Error('Max retries exceeded for Zoom API');
```

This is exponential backoff with jitter, described as the simplest retry strategy for 429 responses by the Zoom plugin in Anthropic's knowledge-work-plugins repository, whose JavaScript example is named `callZoomAPI(url, options, maxRetries = 5)`.